A camera-rental shop's HTTP wrapper stamps the same set of beta flags on every Claude API call. When the developer asks for only the customers Anthropic has limited, the request comes back `400`, and fetching one customer shows nothing about limits at all.

Both symptoms point to the `anthropic-beta` header. With `user-profiles-2026-09-04` or any earlier user profiles beta present, responses for a user profile (the `uprof_` record for an end customer) leave out `enforcement_status` and `enforcement_actions`, the two fields that report restrictions and bans. The same betas make the `enforcement_status[]` list filter return `400`.

Edit the wrapper to remove only the user profiles beta, and keep any other betas in the header. Then rerun the list with `enforcement_status[]=restricted` and `enforcement_status[]=banned`.